**Answering Claude Code permission prompts automatically**

Some permission requests in Claude Code can be settled by a script rather than by a person. A hook, which is a user-defined handler that Claude Code runs at a set point in its lifecycle, can grant or refuse such a request on the user's behalf. When it grants one, it may also adjust the tool's input or add permission rules that spare the user a repeat prompt. The event for this job is `PermissionRequest`, and its answer travels in the `hookSpecificOutput` object of the returned JSON.